With an MCP call timeout of three minutes, the shortest lifetime allowed for agent tokens on a self-hosted Claude Managed Agents server would be four minutes. The floor is always `limits.mcp_call_timeout` plus `1m`, and the ceiling is fixed at `15m`. That lifetime, measured from the `iat` claim to the `exp` claim, is `agent_identity.token_lifetime`, which is `5m` unless you change it. A token that has left the server remains usable until the `exp` it carries.